**Q: I build competitive landscapes for a living. How can Maven Bio slice one, and can it count things?**

The Maven Bio listing in the Claude marketplace says that the connector enables competitive landscaping by indication, with results grouped by phase, company or mechanism. A landscape query returns the programs in a given indication, and those three groupings are the ways to organize it. Counting is covered too: the connector supports counts and aggregations across its entity graph, the linked body of records on drug products, companies, clinical trials, indications, deals, financings, mechanisms and targets. Its tool list includes research_landscape and aggregate_records.